**Q: I assumed the MCP server is the system of record for my event subscriptions. After my client restarts, can I just ask it what I'm subscribed to?**

It's the reverse. In SEP-3415, the MCP Events Extension (created 2026-10-05, Final), the client holds the canonical subscription list and rebuilds server state by resubscribing.

How long the server keeps anything depends on the delivery mode. Push (`events/stream`) is scoped to the connection. Poll (`events/poll`) is per request. Webhook (`events/subscribe`) durability is coupled to the TTL, or time to live, that the server grants.

The trade-off is the thing you ran into: there is no server-side "list all subscriptions" without enumeration per principal, the authenticated identity that subscribed. Note that `events/list` returns the server's event types, so keep your own record of subscriptions.